# Worked example: one question through a chat app built on Claude and AWS Bedrock

Suppose a web application offers a simple chat interface backed by Claude on AWS Bedrock (Amazon Bedrock). The screen shows an input box and a Send button. A user types "Define quantum computing" and clicks Send. Seven steps separate that click from the answer.

1. The user submits "Define quantum computing" through the web interface.
2. The application's server receives a request containing that text.
3. The server uses the Bedrock client to make a request to AWS Bedrock.
4. That request carries the user message along with a model ID, which names a model such as Claude Haiku or Claude Sonnet.
5. The chosen model processes the request and generates text.
6. AWS Bedrock sends back an assistant message, which is the message holding the generated response.
7. The server forwards the response to the user's browser.

At the end, the chat window displays a reply explaining, for instance, that quantum computing can solve some problems much faster than classical computers.

The server appears on both legs of this trip. On the way out, the browser hands the question to the application's own server, and it is the server that contacts AWS Bedrock. In this typical design the browser does not make that call. On the way back, the assistant message arrives at the server first, and the user sees the text once the server has passed it along to the browser. From the user's side the exchange looks like a question followed by an answer, while three parts have each done work: the web interface, the server and AWS Bedrock.